The merger-model skill in Anthropic's anthropics/financial-services repository builds two sensitivity tables for accretion/dilution, the change in the acquirer's earnings per share. The first crosses synergies of $0M, $25M, $50M, $75M and $100M with offer premiums of 15%, 20%, 25% and 30%. The second varies the cash/stock mix across 100% cash, 75/25, 50/50, 25/75 and 100% stock, with one row for Year 1 and one for Year 2.